**MCP server (Claude connector)**

An MCP server is software that speaks the Model Context Protocol (MCP) and gives Claude access to a developer's product or data. The developer who builds it thinks of it as a server, while the people who use Claude meet the same thing under a different name: to them it appears as a connector. A company that wants Claude to reach its product builds an MCP server, and its customers then use that server as a connector in Claude.